Home inspectors upload so much material to a report-writing app that its Claude requests sit just under the request size limit. The developer assumes that any request accepted once can also be continued after it stops.

That assumption fails under Resumable Messages (beta, header `resumption-2026-10-08`). The resumption token, which a later request sends to continue the turn, takes up room: it counts toward the request size limit, and on a cloud platform toward that platform's limit. It also has no fixed length, since it grows with the incomplete block that the response stopped in. When the resuming request wouldn't fit in the request size limit or the context window, the response comes back without a token.

The app should leave headroom in its first request. Because the token's length varies, the app should also avoid keeping it in a database column or a header that has a size limit.